A project manager at a contract research organization has one client with an implant and another with an antibody. She wants a single outline for the background part of both protocols.

The clinical-trial-protocol skill in Anthropic's healthcare plugin (repository anthropics/healthcare) uses one. It has Claude build the Background, Section 2.2 of the protocol, from five subsections:

- A. Disease/Condition Overview
- B. Current Standard of Care
- C. Device Background (devices only) or Drug Background (drugs/biologics only)
- D. Rationale for Current Study Intervention
- E. Similar Clinical Trials and Lessons Learned

Subsection C is the one that comes in two versions, so the implant gets Device Background and the antibody gets Drug Background. Citations and NCT numbers, the trial registry identifiers, come from the skill's Step 1 clinical research, which Claude loads from `waypoints/01_clinical_research_summary.json`.